**Claude Platform OAuth: where each request goes**

Claude Platform OAuth is offered as a Beta Service, which means prerelease software. Endpoints, parameters and behavior can change while the beta runs, and the service might not be suitable for production use.

An integration talks to two hosts. Four OAuth endpoints live on `auth.claude.com`:

- `https://auth.claude.com/v1/oauth/par` receives the pushed authorization request (PAR), in which the app submits its authorization parameters before the person sees anything.
- `https://auth.claude.com/oauth/authorize` is the authorization endpoint, the approval page that opens in a browser.
- `https://auth.claude.com/v1/oauth/token` is the token endpoint.
- `https://auth.claude.com/v1/oauth/revoke` is the revocation endpoint.

Calls about user profiles, and requests that bill a customer, go to the Claude API at `https://api.anthropic.com`.

The first two endpoints work as a pair. A successful PAR call answers with HTTP 201 and two values, `request_uri` and `expires_in`. The app then directs the person's browser to the approval page with exactly two parameters: `client_id` and the returned `request_uri`.

On the PAR, token and revocation endpoints the app has to prove its identity. The method shown here is a variation of `private_key_jwt` from RFC 7523. The app presents a signed JWT called a client assertion, but the app doesn't create it: the developer's identity provider issues and signs it. `auth.claude.com` verifies the JWT against the keys registered for that issuer and against the app's settings.

Each `POST` that authenticates this way has three body parameters. `client_assertion` holds the JWT, `client_assertion_type` holds the fixed string `urn:ietf:params:oauth:client-assertion-type:jwt-bearer`, and `client_id` names the OAuth app. The assertion doesn't replace `client_id`, which stays required.